Cmd+B on macOS, or Ctrl+B on Windows and Linux, shows and hides the sidebar in Claude Desktop. A second shortcut, Cmd+. (Ctrl+. on Windows and Linux), used to perform the same action. Claude Desktop v2.9939.2 removed that second shortcut on 2026-09-24 and left Cmd+B (Ctrl+B) working as before.